Customers at a library's self-service kiosk walk away if a book suggestion takes minutes. The developer has been racing each Claude call against a homemade timer to give up sooner.

Requests from the Anthropic TypeScript SDK (`@anthropic-ai/sdk`) time out after 10 minutes by default, and the `timeout` option changes that. It takes milliseconds and can be set on the client or overridden per request:

```typescript
import Anthropic from "@anthropic-ai/sdk";

const client = new Anthropic({ timeout: 60 * 1000 });

await client.messages.create(
  {
    max_tokens: 1024,
    messages: [{ role: "user", content: "Suggest a mystery novel" }],
    model: "claude-opus-5-6"
  },
  { timeout: 120 * 1000 }
);
```

The client allows one minute, and this call allows two. The limit applies to each attempt, not to the call as a whole. Because the SDK retries timeouts twice by default, the kiosk's total wait can span three attempts.